`api_actor` is the `actor.type` on Claude Compliance API Activity Feed records for requests made with a customer-issued API key to either the Claude API or the Compliance API. For Compliance API calls, the kind of key makes no difference: a Compliance Access Key and an Admin API key both produce this actor type. Its key fields are `api_key_id`, `ip_address` and `user_agent`.